**I can build a pivot table of downtime myself. What does the bad actor ranking in Claude for Manufacturing add?**

It adds a column for the recurring theme in close-out notes, which the plugin's breakdown-diagnosis skill calls the differentiated column of its bad actor mode. Claude is told to fill it only where the notes support a theme.

The skill illustrates the gap with an example. A ranking that says "spindle motor, 412 minutes, 6 events" is a spreadsheet. One that adds "four of six close-out notes mention coupling alignment" is a recommendation. Minutes and event counts show which asset costs the most, and the repeated cause in the notes suggests what to do about it.